**Check the files before overriding a scan result**

An Owner or other administrator in Claude Enterprise who overrides a blocked or warned skill or plugin is deciding for all members with access to it, not only for the person who asked. A pending update has a further effect: once it is let through, it goes out to members in place of the earlier version. Inspect the files and confirm that the source is one you trust before allowing a version past the skill and plugin security scan.